A freelance developer installed a testing plugin for one client's repository at project scope. She now wants it in her other work too, and she plans to uninstall it first because she once saw Claude Code reject a repeat install with `Plugin '<name>@<marketplace>' is already installed globally`.

The uninstall is unnecessary. That message is for plugins already installed at user scope or by managed settings, which are available in every project. A plugin installed only at project or local scope doesn't trigger it. Claude Code lets her install the plugin at user scope as well, which makes it available in her other projects.

She runs the install in a Claude Code session, aiming it at user scope:

```text
/plugin install <name>@<marketplace>
```

Later scope changes are made in `/plugin` under **Installed**.